**A follow-up typed in the middle of a tool call**

A user asks a second question while the agent's lookup is still in progress. If the session was created in Claude Managed Agents with `async_tools={"type": "enabled"}`, the agent is able to reply before the lookup ends, provided the message reaches it. The client should therefore collect input somewhere other than its stream-reading loop and forward the message immediately, without queueing it behind open calls. The method that sends it is `events.send`.